**Which models reject edited history by default?**

Rejection is the default on five models when a request resends thinking after its system prompt, tools, or earlier messages changed: Claude Opus 5.6, Claude Sonnet 5.6, Claude Fable 5.2, Claude Mythos 5.2, and Claude Mythos 5.1 return a 400 error. Rejection is only possible on four others, namely Claude Haiku 5.5, Claude Sonnet 5.5, Claude Opus 5.5, and Claude Fable 5.1. Together they are the models with preserved thinking, and the test is the prefix check. These results assume the beta setting `prefix_mismatch_behavior` is unset, and they don't apply to Message Batches API items.